# Moving a research agent from synchronous calls to batches: what stays and what changes

An agent that uses server tools, which run inside a server-side agentic loop, can move from the synchronous Messages API to the Message Batches API when its answers aren't needed immediately. The comparison below shows what to expect.

| Topic | Behavior in the Message Batches API |
| --- | --- |
| Tool availability | Web search, web fetch, code execution, MCP connectors, advisor, and tool search all work. |
| Agentic loop | The batch worker runs the same server-side loop as the synchronous API. |
| Length of a turn | The loop can go through more iterations before returning `stop_reason: "pause_turn"`. |
| `web_search` pacing | The batch worker throttles it for each organization. |

**Longer turns.** A batch request has no open connection to keep alive, which is why its loop may continue further than a synchronous one. Pauses remain possible, so keep the code that handles them.

**Continuing a pause.** A result with `pause_turn` is an incomplete turn. Submit the paused assistant content in a follow-up request, following the `pause_turn` continuation pattern. That follow-up can be another batch request or a synchronous call. Requests that enable Resumable Messages, which are in beta, follow a different rule: continue them in a later batch, and send the resumption token together with the paused content.

**Search throttling.** Batch requests run with high concurrency, and the throttle keeps them from using up the organization's web-search rate limit. The batch retries throttled requests on its own, so no retry code is needed for this case. The cost is time: a very large batch that depends on web search might take longer to complete, and the schedule should allow for that.